# Design note: prerequisites for rolling out Code Review for Claude Code

**What the feature adds.** Code Review for Claude Code analyzes GitHub pull requests (PRs) with a fleet of specialized agents. They consider the changes in the context of the whole codebase and look for regressions, broken edge cases, security vulnerabilities, and logic errors. Findings arrive as inline comments attached to the affected lines.

**Eligibility.** The organization must be on a Team or Enterprise plan. Having zero data retention enabled rules the feature out.

**Who performs the rollout.** Only an Owner or Primary Owner can enable Code Review. It is turned on once for the organization, and that person selects which repositories to include. The Claude role alone isn't enough, because the same person also needs permission to install GitHub Apps in the GitHub organization.

**What GitHub access is granted.** Setup installs the Claude GitHub App, which requests read and write permissions for three areas: contents, issues, and pull requests. The repositories that the app can access are chosen during installation. If a repository doesn't appear later when picking repositories for Code Review, confirm that the app was given access to it.

**What to decide per repository.** Each repository needs a review trigger, the setting that controls when reviews run. The options are "Once after PR creation," which runs a single review when a PR is opened or marked ready for review, "After every push," and "Manual."

**How to monitor it.** After setup, the **Code Review** section lists the repositories in a table that includes each one's average cost per review, calculated from recent activity.